**`--permission-prompt-tool` in Claude Code**

The `--permission-prompt-tool` flag specifies an MCP (Model Context Protocol) tool that handles permission prompts when Claude Code runs in non-interactive mode. The value must be the tool's full name, in the form `mcp__<server>__<tool>`, and the tool must belong to an MCP server that the run loads.

```bash
claude -p --mcp-config ./mcp.json --permission-prompt-tool mcp__permissions__approve "query"
```

Before it runs the first turn, Claude Code waits for that tool's server to connect. The wait is limited by the `MCP_TIMEOUT` startup timeout, which defaults to 30 seconds.